**Long agent session on Claude Haiku 4.5, lots of reasoning along the way. When the user types a new message, I figured only the tail end gets re-processed, starting from the newest reasoning. Right?**

It reaches further back than that. Claude Haiku 4.5 keeps only the thinking of the turn in progress by default, so a user message that isn't a tool result strips all the earlier thinking blocks together. The prompt cache then misses from the first stripped block onward, not from the most recent one.

If the agent's turn produced five thinking blocks between its tool calls, the miss starts at block one. Interleaved thinking, which puts blocks between tool calls, can therefore invalidate more of the cache. Claude Sonnet 4.5, Claude Opus 4.1, Claude Opus 4 and Claude Sonnet 4 behave the same way on platforms that still serve them.